A legal operations coordinator has enabled a few Claude for Legal plugins, but her attorneys move all day between a draft agreement, a spreadsheet, a slide deck and their email. She wants the same tools inside those programs without restarting the conversation in each one.

Claude for Microsoft 365 provides this. She installs it from Microsoft AppSource at https://marketplace.microsoft.com/en-us/product/office/wa200010453. After installation, typing `/` in the sidebar brings up the skills from any plugin that has been enabled. Connectors, which let Claude read from and (where scoped) write to the team's data, are reachable from that same sidebar. One thread can span Word, Excel, PowerPoint and Outlook, so a discussion begun over a contract in Word can carry on in a workbook or an email.